**Four mistaken beliefs about the Claude Managed Agents advisor**

The advisor is a model that a session's primary thread can consult mid-turn in Claude Managed Agents (beta). Each belief below sounds reasonable and is wrong.

**"A client setting can reveal the advice."** Readability is the policy of the advisor model, following the result variants of the advisor tool on the Messages API. Plaintext models send readable text content. Redacted models, such as Claude Opus 5.6, produce `[{"type": "redacted"}]` as the message content on all client surfaces, although the agent itself receives the full advice server-side. A plaintext advisor such as `claude-opus-4-8` is valid only if the agent's own model is `claude-opus-4-8` or below.

**"An interrupt during a consultation just skips the advice."** A session-level `user.interrupt` stops every thread, and the primary thread is one of them. The advisor thread is terminated and its advice never arrives. Dropping only the consultation takes an interrupt that carries the advisor thread's `session_thread_id`.

**"Advisor caching has to be switched on."** Prompt caching for the advisor is automatic on this surface, and there is nothing to configure.

**"Leaving `advisor` out of an update removes it."** For an agent whose `multiagent` block already has the `multiagent_20261001` type, an update that omits `advisor` keeps the existing one. Removal has to be stated:

```json
{"multiagent": {"type": "multiagent_20261001", "advisor": {"type": "disabled"}}}
```

That body is correct only for agents already on this type. Sent to an agent on the older `coordinator` type, it replaces the whole block and drops the `agents` list.